**Q: Let me check I have this straight. With Zoom's Device Code login, the person types a code on some other device, and the server-to-server option doesn't involve a person at all?**

Yes, both points match the authentication-flows guide in the partner-built Zoom plugin from Anthropic's knowledge-work-plugins repository. In the Device Code flow, meant for TV/IoT devices and CLI tools, the user enters a code on a separate device. Server-to-Server OAuth needs no user interaction.

The two remaining flows work in a third way. Authorization Code, used for user-facing web apps, and Authorization Code + PKCE, used for SPAs and mobile apps, both go through a user consent flow, in which the user grants the app permission.